**Supplying your own fetch implementation**

Developers who want the Anthropic TypeScript SDK client to work with a fetch function they provide rely on a capability dated 2023-07-11. On that day, version 0.5.4 added client support for passing a custom `fetch` function. Two days afterwards, version 0.5.5 followed with another client feature, support for the `signal` request option.